A live sales-call coach sends Claude API requests with `speed: "fast"` so that suggestions arrive mid-conversation. It starts receiving 429 errors, although the developer's monitoring shows plenty of standard rate limit capacity left.

Fast mode requests are governed by their own rate limits, separate from the standard ones, and these limits apply to every model that has fast mode. Going over one returns a 429 error that carries a `retry-after` header, which gives the seconds to wait before retrying.

The developer can look up the limits on the Rate limits page in the Claude Console (`platform.claude.com/spending/rate-limits`). To follow usage against them, the monitoring code should read the `anthropic-fast-*` response headers. Fast mode is in research preview for Claude Opus 5 and is not available on Claude Platform on AWS.